**Why can't a background session use my API key in Claude Code?**

*I've been running Claude Code for a while, and I believed that a background session simply shares the API key of the session that starts it. Today I got a message that mentions `--bare`. What's the link?*

The link is bare mode, the mode that the `--bare` flag refers to. Claude Code shows this message:

```
a background session started from here isn't --bare, so it can't use this session's API key
```

It states a cause and an effect. The background session that would be started from your current session is not `--bare`, and for that reason it cannot use the current session's API key. Bare mode is the Claude Code topic to read up on when this message appears.